# Briefing: the writing advice behind `/status-report`

**Subject:** The three tips in the status-report skill of Anthropic's Operations plugin, and the parts of the skill's report template that relate to them.

**Lead with the headline.** The skill's reasoning is that "Busy leaders read the first 3 lines," followed by the instruction to make them count. The template's first section is the Executive Summary, which runs 3-4 sentences and covers what is on track, what needs attention and key wins. Directly below it is the Overall Status, a single rating chosen from On Track (green), At Risk (yellow) and Off Track (red).

**Be honest about risks.** In the skill's words, "Surfacing issues early builds trust. Surprises erode it." The template gives risks their own table, in which every risk or issue is listed with its impact, its mitigation and an owner:

```markdown
### Risks and Issues
| Risk/Issue | Impact | Mitigation | Owner |
|---|---|---|---|
| [Risk] | [Impact] | [What we're doing] | [Who] |
```

**Make decisions easy.** For each decision that is needed, the skill advises supplying both context and a recommendation. The matching table records the decision, its context, a deadline and a recommended action:

```markdown
### Decisions Needed
| Decision | Context | Deadline | Recommended Action |
|---|---|---|---|
| [Decision] | [Why it matters] | [When] | [What I recommend] |
```

The skill, invoked as `/status-report`, is published in the GitHub repository anthropics/knowledge-work-plugins and is written for reports to leadership or stakeholders.